A wealth advisor has a couple coming in on Thursday to talk about their estate, and she can't remember whether they ever moved the brokerage account into the trust as agreed last spring. She doesn't want to spend the first twenty minutes going over old ground.

The estate-and-tax-brief skill in Anthropic's Claude for Financial Advisors plugin handles this in Step 1, "Since We Last Met — CRM Context." It tells Claude to query the household's CRM, the firm's client-relationship system, for the most recent meeting notes and the open action items tied to the estate plan: trust funding, titling and beneficiary designations. That recap becomes the opening section of the brief. It goes first so that the advisor sees what has changed, or hasn't, before reaching the comparison of the plan against the accounts.